# Email to a new admin: what our standalone Claude Console organization can get from the Compliance API

Hi Noor,

You asked whether we can pull chats and project data from the Compliance API. We can't, and here is what we can do.

We are a standalone Claude Console organization on the Claude API, with no parent organization. Like everyone else, we start by enabling the Compliance API. Our second step is to create a new Admin API key. Claude Enterprise organizations create a Compliance Access Key in claude.ai at that point, while Claude Platform on AWS and Claude Models on Google Cloud (Anthropic managed) organizations create no key of either type.

The key we can create, a Console Admin API key (`sk-ant-admin01-...`), reaches two parts of the Compliance API: the Activity Feed and Safety Cases. Chats, files, projects, users, organization metadata, organization settings and sessions from apps such as Cowork and Claude Code require a Compliance Access Key (`sk-ant-api01-...`). Those are available only inside a Claude Enterprise tenant.

If you plan to use Safety Cases, create the admin key while the Safety Cases API is available, because it works there only under that condition. Reading a flagged message is different again: it takes an access token, and no key replaces it.

The Compliance page may give you a page-not-found error or lack the **Compliance API** section. Check first that you have the admin role. Self-service covers Claude Enterprise organizations and only eligible standalone Console organizations, so if the role is right we might not qualify, and you should write to our account team or Anthropic support.

Thanks,
Dario